November 8 and November 9, 2026 are not comparable days for connector call counts if an organization runs Cowork sessions in Anthropic-managed cloud environments rather than on users' machines. Through November 8, most successful connector calls from those sessions are absent, and Anthropic does not restate the older data. The count steps up on November 9 even when people work exactly as before. The Claude Enterprise Analytics API field with this break is `connectors_used_count` in user activity, under `cowork_metrics` as well as `chat_cowork_unified_metrics.sessions`. Keep totals from each side of the date separate.